**Replacing a startup shell script**

A churn-prediction service for gyms uploads a shell script to every agent job and asks the agent to run it first, just to install Python modeling libraries and a small Node.js web server.

A Claude Managed Agents (beta) cloud environment, the reusable configuration for an agent's sandbox, handles this through its `packages` field. Dependencies are listed per package manager and installed before the agent uses the sandbox. In Python:

```python
environment = client.beta.environments.create(
    name="data-analysis",
    config={
        "type": "cloud",
        "packages": {
            "pip": ["pandas", "numpy", "scikit-learn"],
            "npm": ["express"],
        },
        "networking": {"type": "limited", "allow_package_managers": True},
    },
)
```

The `networking` line matters. When an environment combines `packages` with `limited` networking, `allow_package_managers` must be `true`. Otherwise the API rejects the request with a 400 error, and listing the registry hosts in `allowed_hosts` does not prevent it.